Yusuf launches his team's release-notes skill from a CI script by giving its slash name as the whole prompt. His parser tries to link the skill's messages to a tool call and finds none, and nothing from the skill shows up until the end.

Both behaviors are expected in Claude Code. A forked skill is one that runs in a subagent. When it's started by passing `/<skill-name>` as the `claude -p` prompt, no tool call exists. In `stream-json` output, its messages carry a `parent_tool_use_id` that starts with `forked-command-`, and they arrive together and in order after the skill finishes.

Yusuf should match on the prefix only, because the name after it can differ from the one he typed:

```bash
jq 'select((.parent_tool_use_id // "") | startswith("forked-command-"))'
```

These messages require Claude Code v2.1.287 or later.